A notes section in a comparable company spreadsheet is expected to explain which metrics were picked and why, and a pre-delivery check confirms that it records sources and methodology. The formulas in the spreadsheet are meant to be simple enough for everyone to understand. These expectations come from the principles "Document your choices" and "Transparency beats complexity" and from the output checklist of comps-analysis, a Claude skill in Anthropic's financial-services GitHub repository.